To ask Claude for the temperature in San Francisco through your own TypeScript tool, wait for the message whose `type` is `"result"` and whose `subtype` is `"success"`, then log its `result` field. Those messages arrive from a `for await` loop over the Claude Agent SDK's `query` function, which needs the tool's server under `mcpServers` and `mcp__weather__get_temperature` under `allowedTools`. `getTemperature` below is a tool already defined with `tool()`.

```typescript
import { query, createSdkMcpServer } from "@anthropic-ai/claude-agent-sdk";

const weatherServer = createSdkMcpServer({
  name: "weather",
  version: "1.0.0",
  tools: [getTemperature]
});

for await (const message of query({
  prompt: "What's the temperature in San Francisco?",
  options: {
    mcpServers: { weather: weatherServer },
    allowedTools: ["mcp__weather__get_temperature"]
  }
})) {
  if (message.type === "result" && message.subtype === "success") {
    console.log(message.result);
  }
}
```